**I'm adding a "resend this request" feature to a Go tool built on the Claude API. It should display the model name and then send the saved JSON with nothing lost. How?**

Make two calls on an `anthropic.MessageNewParams` value, where `b` holds the saved bytes. `UnmarshalJSON` fills the fields so your code can read them, and `param.SetJSON` (Anthropic Go SDK v1.20.0 or later) attaches the raw JSON:

```go
var params anthropic.MessageNewParams
if err := params.UnmarshalJSON(b); err != nil {
	panic(err)
}
param.SetJSON(b, &params)
```

From then on `json.Marshal(params)` produces the stored JSON, not the struct's fields, and edits to body fields aren't sent. The pattern is the same for bytes from a database, middleware or a previous request. For a value that is itself a union, like one `ToolUnionParam`, skip `UnmarshalJSON`.